**Filing a session under a project after the work has started**

A member uses a session on January 5, 2027, and adds it to a project on January 12. A report sent with `group_by[]=claude_project_id` keeps the January 5 usage out of that project's rows, because it had no project when it occurred. Claude Platform's Usage and Cost Analytics API (reports by project are in beta, header `analytics-usage-cost-2026-08-24`) treats it as unassigned usage and leaves it in the rows with no project. That outcome holds for usage dated December 15, 2026 (UTC) or later; earlier unassigned usage can be listed under a project.